Shopify is a commerce platform that powers millions of businesses worldwide. Its users range from first-time entrepreneurs to enterprise brands. As described in Anthropic's customer case study on the company, the platform lets anyone start, run and grow a business through online stores, brick-and-mortar locations and everything in between. Shopify built Sidekick, its AI-enabled commerce assistant, using Anthropic's Claude on Google Cloud.